A language-learning company uploaded its lesson-writing guidelines to its Claude workspace as a zip archive months ago. Now the curriculum engineers want those guidelines versioned in GitHub with their code, and they have set aside time to rewrite them in whatever format that requires.

No new format is involved. In Claude Managed Agents (beta), the uploaded guidelines are a custom skill: a directory containing a `SKILL.md` file plus any supporting files. Repository skills, which load from a GitHub repository mounted on a session, use the same `SKILL.md` format.

The engineers commit the directory so the file lands at `.claude/skills/<skill-name>/SKILL.md` in the repository root. A session in a cloud sandbox that mounts the repository through a `github_repository` resource finds it at session start, with no upload and no entry in the agent's `skills` array.